# How to point the orchestration mode example at your project

Anthropic's orchestration mode example is a single-file agent for the Claude API that spreads tasks over parallel subagents. In the Python version, those agents check facts with shell commands on your machine. Work through these steps before a run.

**1. Know where commands execute.** The bash tool is Anthropic-defined, and the example declares it with two fields:

```python
BASH_TOOL = {"type": "bash_20250124", "name": "bash"}
```

No description or input schema is supplied. The example's code carries out each requested command locally.

**2. Launch from the project directory.** The normal working directory comes from this line:

```python
WORK_DIR = os.getcwd()
```

Whatever directory you start the example in is the one where bash runs, so change into the project first.

**3. Leave `DOC_TEST_MODE` unset.** That environment variable serves an automated docs harness. Setting it sends bash to a small temporary fixture directory, removed at exit, so commands would start there instead of in your code.

**4. Consider the launching process's permissions.** The example provides no sandbox. A command issued through the tool can do whatever the process that started the example is permitted to do.

**5. Preserve the credential stripping if you edit the handler.** Each command is wrapped in this form:

```
env -u ANTHROPIC_API_KEY -u ANTHROPIC_AUTH_TOKEN bash --norc -c <command>
```

The two `-u` options unset the API credentials for the command. Adding `--norc` stops bash from reading `~/.bashrc`, a file that could export the same variables and undo the removal.